A contract review request to Claude should contain three inputs: the contract itself, the user's business context, and any aspects of the agreement that the user is worried about. Business context can be as brief as "We're a Series B startup with limited budget flexibility." Concerns might include getting locked in, keeping ownership of data and paid-for work, or having room to leave. Claude uses the context and the concerns to identify what matters most for that user's situation.